Each Google Cloud project used with Claude Models on Google Cloud (Anthropic managed) has its own Anthropic organization. A second project doesn't share the first project's organization, so the account setup is repeated in the second project. The repeat begins at step 2 of that setup, which is enabling the services, and the same applies to every further project.